Building a Progressive Web App (PWA) from a description is the purpose of one plugin in the Claude plugin marketplace. The listing states the aim in one line: "Build secure, full-stack PWAs (Progressive Web Apps) by describing them." That plugin is Exotool, and its marketplace page is claude.com/marketplace/plugins/exotool. The words "secure" and "full-stack" are the listing's own characterization of the apps that it produces.